# Four questions C# developers ask about message threads

A message thread holds a Claude Messages API conversation on the server so that later turns upload only new messages. The feature is in beta (header `message-threads-2026-08-12`, which the SDK's thread helper adds) and supports models such as `claude-sonnet-5-5`.

**I called `SendStreaming` and no request went out. Why?**
In C#, `thread.SendStreaming(...)` doesn't contact the API at the moment you call it. The request leaves once your code begins reading the stream.

```csharp
var stream = thread.SendStreaming(...);  // no request yet
await foreach (var ev in stream)         // the request goes out here
{
    // handle each event
}
var reply = thread.LastMessage;
```

Exiting the `await foreach` early disposes of the enumerator, which frees the thread for another turn.

**Where is the complete response after streaming?**
C# keeps it on the thread as `thread.LastMessage`. Go, Java and PHP do likewise with `thread.LastMessage()`, `thread.lastMessage()` and `$thread->lastMessage()`. Other SDKs read it from the stream: `stream.get_final_message()` in Python, `stream.finalMessage()` in TypeScript and `stream.accumulated_message` in Ruby.

**Why did `LastMessage` show an old answer?**
The streamed turn may have been refused. After a refusal, `thread.LastMessage` still holds the response from the turn before, and on a first turn it holds nothing. Watch the stream's events for `stop_reason: "refusal"`. Go, Java and PHP share this behavior.

**How do I get typed results?**
Create the helper with `client.Beta.Messages.Thread<T>(...)`. The output format belongs to the helper from its creation, and no later turn can replace it. Java follows a similar pattern, using `thread(...)` with `outputConfig(MyClass.class)`, while Python and TypeScript call `thread.parse(...)`.